# Code review: a stop handler for Resumable Messages

The Python function below receives a response, parsed into a dictionary, from the Resumable Messages beta of the Claude API (header `resumption-2026-10-08`). It is called only for responses that have no `available` resumption token. `turn_blocks` collects the content of the turn's `assistant` message, and `run_tools` is the application's own helper.

```python
def finish(response, turn_blocks):
    turn_blocks += response["content"]
    turn_blocks += response["incomplete_content"]
    run_tools(response["content"])
```

**Comment 1: partial items reach `messages`.** `incomplete_content` shows a block that was cut off, with types such as `incomplete_text`, `incomplete_thinking` or `incomplete_tool_use`. It exists to inform, can be ignored on resume, and must not be sent back in `messages`. Filtering by a fixed list is no fix, because types can be added and the current set also includes `incomplete_connector_text`, `incomplete_server_tool_use` and `incomplete_mcp_tool_use`. (`redacted_thinking` has no counterpart and leaves the list empty.) Delete the line.

**Comment 2: tools run on any stop reason.** After `refusal`, the response's tool calls must not be executed. After the rare `schema_enforcement_failed`, they must not be executed either, and the whole response is discarded.

**Comment 3: only the last response is searched.** At `tool_use`, this response's `content` joins the `assistant` message, but earlier responses of the turn can hold tool calls too.

The tool-related branches after revision, with other stop reasons handled elsewhere:

```python
def finish(response, turn_blocks):
    reason = response["stop_reason"]
    if reason in ("refusal", "schema_enforcement_failed"):
        return reason  # no tools run
    if reason == "tool_use":
        turn_blocks += response["content"]
        run_tools(turn_blocks)
    return reason
```